**Where does the mount path go? I want my uploaded CSV at `/data.csv` in a new Claude Managed Agents session (Java).**

It goes on the file resource, through `.mountPath("/data.csv")`, next to the uploaded file's ID. That resource is added on the same `SessionCreateParams` builder that names the agent, the environment and the async tools setting:

```java
var session = client.beta().sessions().create(SessionCreateParams.builder()
    .agent(agent.id())
    .environmentId(environment.id())
    .asyncTools(BetaManagedAgentsSessionAsyncToolsEnabledParams.builder().build())
    .addResource(BetaManagedAgentsFileResourceParams.builder()
        .fileId(file.id())
        .mountPath("/data.csv")
        .build())
    .build());
```

Here `agent` is an agent you created earlier (a session needs one that already exists), `environment` is the environment from `client.beta().environments().create(...)`, and `file` is the result of `client.beta().files().upload(...)`. All of these calls sit in the beta namespace of the Anthropic Java SDK.